The `output_format` parameter of `client.messages.parse()` in the Anthropic Python SDK receives the Pydantic class itself, written as `output_format=Invoice`. It supplies the schema for structured outputs, the Claude Platform feature that makes the response follow that schema. The text to be processed has its own place, an ordinary user message:

```python
import anthropic
from pydantic import BaseModel


class Invoice(BaseModel):
    invoice_number: str
    customer_name: str


client = anthropic.Anthropic()
invoice_text = "Invoice #12345\nCustomer: Acme Corp"
response = client.messages.parse(
    model="claude-opus-5-6",
    max_tokens=4096,
    output_format=Invoice,
    messages=[
        {"role": "user", "content": f"Extract invoice data from: {invoice_text}"}
    ],
)
```